**`effort` set to `"low"` for routine agents**

The `effort` option in the Claude Agent SDK controls how much reasoning Claude applies, and `"low"` means minimal reasoning with fast responses. It suits agents with routine jobs, such as those that only read files or list directories, and it reduces token usage and cost. Set `effort` in the top-level `query()` options for the session, or in the `effort` field on `AgentDefinition` for one subagent. Not all models support the effort parameter.